**Q: I don't have a webhook secret yet for Anthropic's Vercel sandbox quickstart. Am I right that I can do the first deploy with a dummy value?**

Yes. For the first deploy of the claude-quickstarts Vercel self-hosted sandbox demo, `ANTHROPIC_WEBHOOK_SECRET` can be any placeholder; the real secret is issued later, when the deployed URL is registered as a webhook. The other two variables need real values: the `env_...` ID from the `ant apply` setup and the environment key minted in the Console.

```sh
cd vercel
npm install
vercel link
vercel env add ANTHROPIC_ENVIRONMENT_ID
vercel env add ANTHROPIC_ENVIRONMENT_KEY
vercel env add ANTHROPIC_WEBHOOK_SECRET
vercel deploy --prod
```

The last command prints the deployment address, `https://<project>.vercel.app`.